# The `mcp_servers` parameter

`mcp_servers` is an optional body parameter of the Claude API's beta `POST /v1/messages/count_tokens` endpoint, which counts a Message's tokens without creating it. The parameter lists the MCP servers to be used in the request. Its value is an array of `BetaRequestMCPServerURLDefinition` objects, and the array has a `maxItems` of 20, so one request can name no more than 20 servers.